**Content pilot in Anthropic's retail guide: what gets written?**

The AI-powered content generation and marketing optimization pilot in Anthropic's Enterprise AI Transformation Guide for Retail has systems generate and optimize content at scale. The guide lists five kinds of output: product descriptions for e-commerce catalogs, category landing pages optimized for SEO (search engine optimization), email marketing campaigns along with subject line variations, social media posts, and product variant descriptions covering every color/size combination. None of it is published automatically, because the guide places human review before publishing.